Recommendation, Section 9 of the aia-generation skill's default AI impact assessment template, gives one of four outcomes: APPROVED, APPROVED WITH CONDITIONS, CHANGES REQUIRED or NOT APPROVED. Any conditions are listed as specific actions before deployment, each with an owner and a deadline. It states whether privacy review is required, by running `/privacy-legal:pia-generation` if that plugin is installed, and it ends with a sign-off. The skill belongs to the ai-governance-legal plugin in the anthropics/claude-for-legal repository.